**The Files page in the Claude Console shows the wrong project's uploads. How do I get it to show my other workspace?**

You're already in the right place. The Claude Console's workspace picker is in the sidebar of pages that belong to a workspace, and Files (`platform.claude.com/files`) is one of them. Use the picker there to choose the workspace you want.

The same approach works from anywhere in the Console: open a page that belongs to a workspace, such as Files, then switch with the sidebar picker. If the workspace you need is one you haven't been added to, note that organization users and developers have to be added to each workspace by an admin.